**Reviewing and deleting organization invites in Go**

An organization's invites arrive as a `*pagination.Page[anthropic.OrganizationInvite]` from GET /v1/organizations/invites. With the Anthropic Go SDK, that list comes from `client.Organization.Invites.List` and an `anthropic.OrganizationInviteListParams` query. To get rid of a particular invite, a program sends DELETE /v1/organizations/invites/{invite_id} and receives `*anthropic.OrganizationInviteDeleteResponse`; the method for this is `client.Organization.Invites.Delete`, called with the invite ID.

```go
// query is an anthropic.OrganizationInviteListParams
page, err := client.Organization.Invites.List(ctx, query)

deleted, err := client.Organization.Invites.Delete(ctx, inviteID)
```